**Migration note: moving to Claude Opus 5.6, Claude Fable 5.2, or Claude Mythos 5.2**

Three Claude models suit work in which intelligence matters most. This note compares them and lists the checks to make before existing code is pointed at one.

| Model | Model ID | Purpose or access |
| --- | --- | --- |
| Claude Opus 5.6 | `claude-opus-5-6` | Long-running agentic coding and knowledge work |
| Claude Fable 5.2 | `claude-fable-5-2` | Demanding reasoning and long-horizon agentic work; open to all customers |
| Claude Mythos 5.2 | `claude-mythos-5-2` | Same capabilities as Claude Fable 5.2; verified organizations only |

**Access.** Claude Mythos 5.2 is limited to organizations verified through Anthropic's verification programs, of which the Cyber Verification Program is one example. An organization without that verification gets equal capabilities from Claude Fable 5.2.

**Shared behavior.** Adaptive thinking is always on for Claude Opus 5.6, Claude Fable 5.2, and Claude Mythos 5.2. Moving among the three does not change that.

**Checks before the move.**

1. Read the migration guides for the target model's breaking changes before porting existing code to it.
2. If your organization has a zero data retention (ZDR) arrangement, review the target model's data retention requirements before using it.

**When Opus should give way to Fable.** A team that began on Claude Opus 5.6 has a defined trigger for moving. The switch to Claude Fable 5.2 is warranted when evals run at `xhigh` or `max` effort, two levels of the parameter that trades intelligence for speed and cost, remain inadequate on demanding reasoning or long-horizon agentic work.